**Finding out who holds the Primary Owner role**

A member who is unsure which account is the Primary Owner of their Claude Team or Enterprise organization has two routes to the answer. Some organizations designate an internal help contact, who is displayed in place of the Primary Owner and can be asked directly. Naming that contact leaves the Primary Owner role where it was. Without such a contact, the Primary Owner can usually be looked up in the same location, which is Settings > Account.